The `client/` directory of Simple Chat App, a Claude Agent SDK demo in the GitHub repository anthropics/claude-agent-sdk-demos, holds the React frontend. `App.tsx` is the main app component. Under `components/`, `ChatList.tsx` is the left sidebar with the chat list and `ChatWindow.tsx` is the main chat interface. Under `hooks/`, `useWebSocket.ts` is the WebSocket hook. Their paths relative to the project root are:

```
client/App.tsx
client/components/ChatList.tsx
client/components/ChatWindow.tsx
client/hooks/useWebSocket.ts
```